The root-cause-capa skill in Anthropic's Claude for Manufacturing plugin states the purpose of statistical process control (SPC) this way: "to catch the process that is fully in spec and clearly heading out." Its illustration is a run in which every part passed, yet the last forty measurements sat above the centreline and were trending. The skill treats that as a different finding from a single bad part, and it notes that no individual inspection would ever flag it.